Commuters rely on a rail-delay app whose agent checks two operators' timetable sites with `claude-haiku-5-5`. The container's outbound access is currently wide open, and the team's firewall tooling matches IP addresses, while the sites are known by hostname.

For an agent built on the browser toolset (beta, in the Claude Platform Python and TypeScript SDKs), the container's egress rules should allow outbound connections only to the hosts the task needs. In this app that means the hosts behind the two timetable sites. The URL policy can't stand in for this, because it checks only `navigate` URLs and isn't a network control.

The mismatch between names and addresses has a direct answer: when the rules match IP addresses, resolve the allowed hostnames when the container starts. The same egress policy should block link-local and private ranges and restrict DNS to the container's resolver.